**Q: No customer-managed key on our side. Does that rule out Enterprise Frontier Safeguards, or does Anthropic supply everything?**

Neither is quite right. On Claude Models on Google Cloud (Anthropic managed), Enterprise Frontier Safeguards (EFS), currently in beta, treats the two cloud resources differently. Your own encryption key is optional: a workspace without one uses an Anthropic-managed key. Your own storage bucket is required, so you can't use EFS without one.

Both resources are added in the same place. Open the Data retention page in the Claude Console (platform.claude.com/data-controls/retention) and select **Organization** at the top of the page. Add your bucket there, plus a key if you choose to bring one.